**We sell in a niche where product cards don't cut it, and I'd like our commerce agent to show its own kind of card. How does the commerce-builder plugin say to add one?**

The commerce-ui-tools skill in the commerce-builder plugin for Claude Code says to build a `PresentationExtension`, found in `commerce_common/presentation.py` of the anthropics/commerce-agents repo. It holds what the model sees, namely the tool description and the `input_schema`. It also holds the `payload_model`, which validates the same shape as that schema, and the `component` name, the string that the host renders. Finally it holds the enrich hook, the server-side step that joins facts from records tools returned in the session and drops ids without provenance.